**I'm about to generate my first key for the Claude API and I like knowing what a form will ask before I open it. What decisions should I have ready?**

Prepare a name and three choices. When you create a Developer API key (the secret your code uses to call Claude) in the Claude Console, the dialog asks you to name it and then set the following:

- **Expires** controls how long the key lasts, and it can't be changed later.
- **Linked account** says who the key acts as, for example you or a service account.
- **Scope** picks the workspace the key works in, with **Organization** available for a key that needs several workspaces.

So decide on its lifetime, its identity and its workspace beforehand.